**Questions and answers: what the defendant must have done**

These questions concern three baseline templates in the claim-chart skill of Anthropic's litigation-legal plugin. The templates are not controlling law, and the user's jurisdiction may add, drop or reword elements.

*How does the conversion template describe the defendant's conduct?*
It calls for a wrongful act, explained as an exercise of dominion inconsistent with the plaintiff's rights. That is the second of three elements based on Restatement (Second) of Torts § 222A. The first is the plaintiff's ownership of, or right to possess, the property at the time of conversion, and the last is damages.

*Does intentional infliction of emotional distress require an intent to cause distress?*
The baseline offers two routes: intent to cause severe emotional distress, or reckless disregard of the probability of causing it. The template, drawn from Restatement (Second) of Torts § 46, has four elements in all. The other three are extreme and outrageous conduct, severe emotional distress itself, and actual and proximate causation.

*What must be shown against a defendant accused of aiding and abetting a breach of fiduciary duty?*
The defendant's element is knowing participation in the breach. Two elements come before it: a fiduciary duty must exist, and the fiduciary must have breached that duty. Damages proximately caused make up the fourth.

*Do all three lists state causation the same way?*
They do not. The emotional distress template lists actual and proximate causation as its own element, the aiding and abetting template folds it into "Damages proximately caused", and the conversion template lists only "Damages".